During code review at a ferry-ticketing company, a reviewer spots a function that assembles headers by hand. It serves a tool that fetches the cases Anthropic sends for review, and it has three branches, one per platform. Only the Claude API branch sets a version header, because the author thought the cloud routes didn't need one.

All three need it. The tool calls the Safety Cases API, a beta part of the Compliance API, and every request to it must carry the `anthropic-version` header. That holds on the Claude API, on Claude Platform on AWS, and on Claude Models on Google Cloud (Anthropic managed), for listing, reading, and responding alike.

The fix is to move `anthropic-version` out of the branches and into the shared code. The branches keep what does differ: the credentials and the base URL. On AWS, the header that can be left out is `anthropic-workspace-id`.